**Claude Fable 5.2: price and specs?**

Claude Fable 5.2 has a base price of $8 per million input tokens and $40 per million output tokens. Its context window holds 1M tokens, and it can return up to 128K output tokens on the synchronous Messages API. Adaptive thinking, in which the model decides how much to think and the effort parameter steers it, is always on for Claude Fable 5.2. Effort defaults to `high` on the Claude API. The reliable knowledge cutoff is Jun 2026. For scale, Claude Opus 5.6 costs half as much, at $4 / $20 per million tokens.